# Two DSAR letters compared: acknowledgment and substantive response

Step 5 of the dsar-response skill, part of the privacy-legal plugin in Anthropic's claude-for-legal repository, drafts two letters for each Data Subject Access Request (DSAR). Its reason is that most regimes expect or require a prompt acknowledgment separate from the substantive answer. The skill rules out merging them into one letter that waits for the 45-day deadline.

| | Step 5a: acknowledgment | Step 5b: substantive response |
|---|---|---|
| Timing | Target of same-day to 3–5 days after receipt | By the statutory deadline, or the internal SLA (the team's own response target) if that is tighter |
| Content | Confirms receipt, states the request as understood, gives the response clock and target date, asks for outstanding identity-verification material | The disclosure, deletion confirmation or portability export itself |
| Substantive disclosure | None | Yes |
| Prior work | Identity verification may still be outstanding | Identity verification, data location and exemption analysis must all be complete |

The acknowledgment has a purpose of its own. In the skill's view it is the first sign visible to a regulator that the DSAR process is working, and it makes a duplicate request or an early complaint less likely.

Several rules apply to both letters equally. They are external deliverables addressed to the data subject, so neither carries the work-product header. That header is prepended to the internal notes, logs and exemption analyses, which are attorney work product and are kept apart from the letters. Both letters also remain drafts until a licensed attorney has reviewed, edited and approved them. The skill's warning is that sending commits the controller to a position, may waive exemptions and may start a regulator's clock.